Workspaces can separate traffic that uses Enterprise Frontier Safeguards (EFS, a Claude Platform beta) from traffic that doesn't, but they can't do the same job for protected health information (PHI). The boundary for PHI is the organization, so those workloads need a different organization without EFS. The reason is the confirmation given in the Verification Portal, which keeps PHI out of all the organization's workspaces and which Anthropic stores as the no-PHI record.